**Q: We've got a service account that's already a member of one of our Claude API workspaces. How can I inspect that particular membership and then change it, and what do I log in with?**

Address the membership with both the workspace ID and the service account ID:

```
GET  /v1/organizations/workspaces/{workspace_id}/service_accounts/{service_account_id}
POST /v1/organizations/workspaces/{workspace_id}/service_accounts/{service_account_id}
```

Get Service Account Workspace Member, the `GET` call, retrieves it. Update Service Account Workspace Member, a `POST` to the same path, updates it.

For credentials, both calls require an OAuth access token with the `org:admin` scope. That token can come from running `ant auth login --scope org:admin` or from a workload identity federation rule. An Admin API key is not accepted for either request.